A pull request for a board-game rules assistant adds an uploaded package of house-style instructions and scoring scripts for Claude. It also adds a README sentence, written from memory, saying that the feature falls under zero data retention. A reviewer asks the author to check before merging.

The sentence is wrong. The package is an Agent Skill, a folder of instructions, scripts, and resources that a Messages API request lists in its `container` parameter and runs through the code execution tool. Agent Skills through the API are not eligible for zero data retention, abbreviated ZDR. Skill data is retained according to the standard policy.

An accurate replacement for the README would read: "This assistant uses Agent Skills through the Claude API. The feature is stable, it is not ZDR-eligible, and Skill data follows standard retention."